**Full reply or text only: choosing the assistant turn**

How much of Claude's previous reply belongs in the next request depends on why an Agent Skills conversation continues. If the user is asking a new question, the assistant message can be the reply's text, while the container ID carries the execution state. If the API paused long-running work, the reply returns as-is. Either way, the earlier container ID is sent again. In the Python SDK, the new-question case uses `"\n".join(block.text for block in response1.content if block.type == "text")`, and the paused case, marked by `pause_turn`, uses the complete `response.content`.